A very long Claude Code conversation left alone until its one-hour prompt cache expires would have to be reprocessed in full on the next message. Version 2.1.299, released October 14, 2026, addressed this in the terminal by compacting any conversation of 200K+ tokens after roughly 54 idle minutes, shortly ahead of that expiry. The feature is called idle compaction. Someone who wants a different size threshold sets `CLAUDE_CODE_IDLE_COMPACT_MIN_TOKENS`, and someone who wants no idle compaction at all adds `"idleCompaction": false` to settings.json. Neither control works on versions older than v2.1.290.